**Q: I'm new to this. What sort of tasks do finance teams usually give Claude first?**

Three traits recur, according to Anthropic's guide "Claude for the financial industry." The work that financial services teams tend to bring to Claude first is output-heavy, meaning spreadsheets, presentations and documents. It follows a standard shape. And a senior person reviews it before it ships.

The guide's example of the division of labor is that Claude takes on the drafting so reviewers can focus on the work that requires judgment. Anthropic illustrates the pattern across four sectors: investment banking and private equity, retail and commercial banking, wealth and asset management, and insurance.